# Questions and Answers: Preparing Genes and Cells from Different Platforms

These answers follow the sysVI batch-correction reference of the scvi-tools skill, found in the bio-research plugin of anthropics/knowledge-work-plugins. The reference calls each technology, study or lab a "system".

**How do I see which genes two datasets share?**
Intersect their variable names with `adata1.var_names.intersection(adata2.var_names)` and print the length of the result.

**What if the overlap is too small?**
Use gene mapping, or impute the genes that are missing. The troubleshooting table explains a low number of common genes by the datasets coming from different platforms, and it lists gene name mapping as the fix.

**Does the pipeline function deal with gene overlap itself?**
It does so by restriction. `integrate_cross_system` writes each system's name into that dataset's `obs`, concatenates the datasets with `sc.concat`, and keeps only the genes that all of them have in common. It then copies the counts into `adata.layers["counts"]`.

**How does it choose highly variable genes?**
Selection runs on the counts layer with the `seurat_v3` flavor, and the system serves as the batch key:

```python
adata.layers["counts"] = adata.X.copy()

sc.pp.highly_variable_genes(
    adata,
    n_top_genes=n_top_genes,
    flavor="seurat_v3",
    batch_key=system_key,
    layer="counts"
)
adata = adata[:, adata.var["highly_variable"]].copy()
```

The defaults are `n_top_genes=4000` and `system_key="system"`.

**One system dominates my integrated result. Why?**
According to the troubleshooting table, the cause is unbalanced sizes among the datasets. The listed solution is to subsample the larger dataset.